**Q: The `/eval-builder` summary gives me overall scores, but I want to know which specific bugs slipped past. Also, can I still look at last week's run?**

Ask Claude in both cases. Each score from Claude Code's `/eval-builder` (public beta) combines the results from many pull requests, so to learn which bugs `/code-review` missed and why, ask Claude directly.

Earlier runs remain available because the results are saved next to your test set, the saved list of past pull requests. One limit applies: once your set has 20 pull requests that introduced a bug, the eval keeps about a third of it as a final check, and you see only total scores for that third.